The `audit-support` skill in Anthropic's finance plugin opens with a warning about its limits. It assists with SOX compliance workflows but does not provide audit or legal advice, and it says qualified financial professionals should review all testing workpapers and assessments. The skill also notes that "significance" and "materiality" are context-specific concepts that auditors ultimately assess. Its stated intent is to help professionals create and evaluate effective internal controls and documentation for audits.